`model` is the Claude Tag setting for which model Claude uses in Slack, and it appears under `items.settings` in the Anthropic Terraform provider's `anthropic_beta_claude_tag_slack_workspaces` data source. Its value is either a model identifier or the name of a model line. The nearest settings level that sets it decides. If no level sets it, Claude falls back to the product's default model.